A graduate student named Priya is setting up paper search for a Claude agent and gets stuck on a number: Pinecone wants the length of her vectors before it creates an index, and she has been guessing from forum posts.

She can measure it instead. The Claude Cookbook tutorial "Claude RAG agents with LangChain v1" (March 14, 2024; Python, `langchain-community==0.0.27`, `voyageai==0.2.1`) finds the dimensionality, meaning how many numbers each embedding vector holds, by embedding a throwaway string and checking its length:

```python
from langchain_community.embeddings import VoyageEmbeddings

VOYAGE_API_KEY = "<YOUR_VOYAGE_API_KEY>"
embed = VoyageEmbeddings(voyage_api_key=VOYAGE_API_KEY, model="voyage-2")

vec = embed.embed_documents(["ello"])
len(vec[0])
```

For Voyage AI's `voyage-2` model, this returned 1024. Because `embed_documents` takes a list, the single vector is `vec[0]`. Priya passes `dimension=len(vec[0])` when she creates the index, so the value comes from the model itself. The call needs a Voyage AI API key.